**Is there a fixed words-to-tokens ratio I can use to estimate Claude API costs?**

A single ratio won't hold, because the token count for a given text depends on three things: the model's tokenizer, the language the text is in, and the type of content. Tokenizers differ across Claude models. Claude 4.7 and later models and Claude Mythos Preview (`claude-mythos-preview`) yield approximately 30 percent more tokens for identical text than earlier models do.

To learn how many tokens a request uses, count it with Token counting on the Claude API and supply the ID of the model you plan to call. If you're comparing two models, count the request once with each model's ID.